**Q: I run a lab and have a postdoc joining soon. Would the two of us use the scientific-problem-selection skill the same way?**

A: No, this skill in Anthropic's Bio-Research plugin gives the two roles different guidance. Postdocs are pointed to all nine component skills, with emphasis on independence and risk management, over 1-2 weeks of intensive planning. The occasions it names are starting a new position, planning independent projects and applying for fellowships. Principal investigators focus on Skills 1, 3, 4 and 6, which cover ideation, impact, parameters and adversity. For them the timeline is ongoing and integrated into lab culture, and the occasions are a new lab, a new direction, mentoring trainees and grant cycles.